Which AWS route to Claude lets a team see Managed Agents sessions in its observability platform? Amazon Bedrock and Amazon Bedrock (bedrock-runtime) each list OpenTelemetry tracing for the Messages API and for no other API. The third AWS offering traces Messages API requests as well and adds Managed Agents, with all models covered for both. For OpenTelemetry traces of agent sessions on AWS, the listed option is Claude Platform on AWS.